# Code review: a refusal handler that uses fallback credit (Python)

The change below handles refusals from `claude-opus-5-5` by retrying on `claude-opus-4-8`. It uses fallback credit, the Claude Platform beta (header `fallback-credit-2026-07-01`) that bills such a retry at cache read prices when it sends the refusal's token. The helper `send(model, messages, token)` wraps `client.beta.messages.create` with the beta header and `cache_control={"type": "ephemeral"}`.

```python
response = send("claude-opus-5-5", messages)
token = response.stop_details.fallback_credit_token
partial = {"role": "assistant", "content": response.content}
try:
    response = send("claude-opus-4-8", [*messages, partial], token)
except anthropic.BadRequestError:
    response = send("claude-opus-4-8", messages, None)
```

**No refusal check.** Confirm that `stop_details` is present and that `stop_details.type == "refusal"` before reading from it. The token itself may be absent, so guard the attempts that use it with `if token:`.

**The partial response is not cleaned.** Before appending it as an `assistant` message, filter out `tool_use` blocks and call `rstrip()` on the last block's text if that block is text.

**A step is missing.** After the continuation fails, the original messages should be sent with the token before the token is dropped.

**Server tools can run twice.** The tokenless retry is unconditional here. Skip it when the refused content holds `server_tool_use` or `mcp_tool_use` blocks, and let the error reach the caller, which can show the cost or ask first.

**Suggested structure.** Collect `(messages, token)` pairs in a list named `attempts`, then loop over them. Break on success, move on after a 400, and re-raise on the final attempt.

```python
numbered = enumerate(attempts, start=1)
for index, (retry_messages, retry_token) in numbered:
    try:
        response = send("claude-opus-4-8", retry_messages, retry_token)
        break
    except anthropic.BadRequestError:
        if index == len(attempts):
            raise
```